**Q: I cloned anthropics/claude-quickstarts and found `preferences.example.md` under `managed-agents/daily-brief`. What is it, and are the IDs in it real?**

It is a template preferences file for the daily-brief quickstart, an agent that runs on Claude Managed Agents as a scheduled deployment. Each weekday that agent reads Slack channels and GitHub pull requests and posts one short brief to a Slack channel. The values in the template are placeholders. That covers the Slack user ID `U0456789123`, the channel IDs such as `C0345678912`, the channel names such as #example-brief and #example-support, the GitHub login `your-login`, and the repository `example-org/example-repo`. They show where your own identity, channels and repositories go.